A retired engineer can no longer get into his Claude account and wants a copy of his data. The usual "Get help" menu sits behind the login he cannot pass, so he assumes he is stuck. Anthropic keeps a route open for locked-out users through the Help Center. He clicks the message icon in the lower right corner of the Help Center, starts a conversation, and selects "I can't login." Through this path, Anthropic can help with three things: account deletion, data exports and subscription support. His request for a data export is one of them, so he can make it without signing in.